Faster lookups and cleaner data are what sales teams may want from their CRM, while sales operations teams run bulk updates, and CRM admins and developers configure modules, fields, layouts, and automation. These are the audiences named under "Ideal for" in the Claude marketplace listing of the Zoho CRM connector, which connects Claude to Zoho's cloud sales and customer platform.